Tickets that moved to "in progress" or "done", together with the items coming up in the sprint, can be brought into a daily standup update straight from the team's ticketing tool. The condition is that a project tracker connector is available. Pulling those tickets and showing those sprint items are the two tracker instructions that Claude receives from `/standup`, a skill of the Engineering plugin in Anthropic's `anthropics/knowledge-work-plugins` repository.